**Q: One of my Message Batch requests came back with `usage.output_tokens` higher than the `max_tokens` I set. I thought that was a hard ceiling for the request. Bug?**

It is expected behavior if the request used server tools. In a Message Batch request's `params`, `max_tokens` sets the maximum number of tokens to generate before stopping, but the limit applies to each call to the requested model. A request that uses server tools can call the model more than once, so the total in `usage.output_tokens` can exceed `max_tokens`.

Output can also be shorter than the limit, since the model may stop before reaching the maximum. The highest value that `max_tokens` accepts differs from one model to another, so check it for the model you request.